Leila supports 80 engineers at an online retailer on Claude for Enterprise. She wants to find the teams whose merged work rarely involves Claude Code so that she can offer training, but the ranking she sees lists only ten names.

That ranking is the "Leaderboard" chart in the Claude Code analytics dashboard at claude.ai/analytics/claude-code, and it shows only the top 10 users. The data for everyone else is one click away: the **Export all users** button on the Leaderboard chart downloads contribution data for all users as a CSV file. Leila can open that file in a spreadsheet and group the people by team herself. The chart depends on contribution metrics being enabled, which are in public beta on Claude for Teams and Claude for Enterprise plans. Admins and Owners can view the dashboard.